Suppose a Claude Enterprise administrator queries member activity in the Claude API with `starting_date=2026-03-01` and `ending_date=2026-04-01`. The last active day reported for a user can fall anywhere from March 1 through March 31, since the start is included, the end is excluded, and no earlier day is ever returned. A single-day query with `date=2026-03-10` reports March 10 itself. The field behaving this way is `last_activity_date` in List User Activity (`GET /v1/organizations/analytics/users`, beta, `read:analytics` scope), which appears only once last-activity reporting is enabled for the organization.